**Why does the Compliance API matter for Enterprise Frontier Safeguards, and where do I confirm that it's on?**

Find the **Compliance API** toggle on the Claude Console's Compliance page, `platform.claude.com/data-controls/compliance`. If you're partway through the workspace form, open it in another tab.

On Claude Platform on AWS, Enterprise Frontier Safeguards (EFS, in beta) relies on it twice. First, turning on EFS turns on Access Transparency, which records Anthropic personnel access to covered data. With the Compliance API off, Access Transparency can't turn on, and Anthropic refuses the save. Second, requests sent while it's off might not have a Transcript for your team to read, even after you turn it on. Check the toggle before you send requests, and keep it on.